**`POST /v1/agents/{agent_id}/unpause` with curl**

This endpoint lifts a pause on a self-hosted Claude Managed Agents server and responds with the agent, whose `status.type` is now `active`. It takes the `managed-agents-2026-04-01` beta header:

```bash
curl -sS --fail-with-body -X POST \
  "$ANTHROPIC_BASE_URL/v1/agents/{agent_id}/unpause" \
  -H "x-api-key: $ANTHROPIC_API_KEY" \
  -H "anthropic-version: 2026-10-21" \
  -H "anthropic-beta: managed-agents-2026-04-01"
```

Replace `{agent_id}` with the agent's ID; `x-api-key` carries the server API key. Call it only after the agent has reached `paused`. Sent earlier, it can let a worker run an open tool call with no client message, or let the agent answer an earlier message.